To tell the Claude API which member to remove from an organization, a caller writes that User's ID directly into the request path. For the User `user_01WxYzAbCdEfGhJkMnPqRsTu`, the request becomes `DELETE /v1/organizations/users/user_01WxYzAbCdEfGhJkMnPqRsTu`. That final segment is the string path parameter `user_id`, and Remove User defines no other path parameter.